A travel agency's support bot handles rebooking one step at a time: a turn looks up a reservation, perhaps changes it, then answers the traveler. The developer heard that letting Claude call tools from scripts cuts costs and is about to switch it on everywhere.

For this bot, programmatic tool calling on the Claude API probably will not help. The feature has Claude invoke tools from code in a code execution container (`code_execution_20260120` or later), which adds a small fixed overhead. Anthropic evaluated it internally on a production Claude model using τ²-bench, a benchmark covering airline, retail and telecom domains in which each turn makes one or two sequential tool calls. Scores stayed the same, and cost rose by roughly 8 percent. Workflows made of sequential single calls do not benefit, so direct tool calling suits the rebooking flow.